A developer building a tutoring platform has a model gateway that counts usage per instructor. The counts rely on headers from a self-hosted Claude Managed Agents server. She now considers having the gateway allow or block calls based on the same headers.

Those headers use the `creator_subject` and `creator_issuer` sources in `inference.headers`, written like `{ from: creator_subject }`. The first is the single sign-on subject of the session's creator, and the second is the `issuer_url` of the creator's identity provider. They are meant for metering at your own model gateway and are not for granting access, so the allow-or-block idea doesn't fit them.

Two handling rules apply. The server leaves both headers out of calls that go to an inference provider's own hostname. When calls pass through her gateway, the gateway should remove both headers before it forwards a call, since a subject can be an email address.